# Decision guide: going back to Claude Code's classic renderer

Fullscreen rendering, a research preview in the Claude Code CLI, draws on the terminal's alternate screen buffer. The classic renderer leaves the conversation in native scrollback, where your terminal's `Cmd+f` and tmux copy mode behave normally. If you want that behavior back, choose the method that fits your situation.

| Situation | What to do |
| :- | :- |
| You are in a fullscreen session and want to switch back | Run `/tui default` |
| You enabled fullscreen with `CLAUDE_CODE_NO_FLICKER` | Unset that variable |
| You want classic whatever the saved `tui` setting says | Set `CLAUDE_CODE_DISABLE_ALTERNATE_SCREEN=1` |
| The session is a background session opened from agent view or `claude attach` | No switch exists, because it is always fullscreen |

**What `/tui default` does on the way out.** Claude Code may ask what made you switch before it relaunches. Answering is optional: type a reason and press `Enter` to send it, or press `Esc` to skip. Both paths end with the CLI relaunching into the classic renderer.

**Forcing classic from the environment.** This launch overrides a saved fullscreen preference:

```bash
CLAUDE_CODE_DISABLE_ALTERNATE_SCREEN=1 claude
```

**Why background sessions are excluded.** To display such a session, the attaching terminal enters the alternate screen buffer. The classic renderer would have neither scrollback nor mouse handling in that buffer, so Claude Code ignores both the `tui` setting and `CLAUDE_CODE_DISABLE_ALTERNATE_SCREEN` for these sessions.